As uploads accumulate in a Claude project, the project knowledge can get close to the context window limit. A user on a paid Claude plan does not have to switch anything on at that point, since Claude expands the project's capacity by itself. The mechanism that it turns on automatically is called RAG mode.